**I've got one giant prompt that juggles five different concerns, and I keep wondering if I should break it up. When is splitting into simultaneous calls worth it?**

Anthropic's "Building Effective AI Agents" guide recommends parallelization, meaning running several agents or model calls at the same time, in two situations. One is when a task divides into subtasks that can be processed simultaneously for speed. The other is when multiple perspectives are needed to reach higher-confidence results. A prompt with five concerns matches a further point the guide makes: for complex tasks with multiple considerations, AI models generally perform better when a separate call handles each consideration. The reason it gives is that separate calls allow focused attention on each specific aspect.